**Pasting base64 into the prompt text**

*To get a report summarized, I concatenated the base64 of the PDF onto my instruction string and sent that to Claude from C#. Feels hacky. Is there a proper way?*

There is a dedicated block for it. In the Claude C# SDK, make the user message's content a list with two entries: a `DocumentBlockParam` whose source is a `Base64PdfSource`, and a `TextBlockParam` with the instruction.

```csharp
new UserMessageParam {
    Content = new List<ContentBlockParam> {
        new DocumentBlockParam { Source = new Base64PdfSource { Data = base64String } },
        new TextBlockParam { Text = "Summarize this PDF" },
    },
}
```

Your encoded report goes in `Data`. You can skip `MediaType` and `Type`, because `Base64PdfSource` assigns `"application/pdf"` and `"base64"` to them automatically.